When you build a Claude Code plugin and want to name it, or attach a version number and a description, that information goes in one JSON file, separate from the skills, agents, and other components the plugin provides. Further metadata can go there too. Plugins usually have this file, which is called the manifest and lives at `.claude-plugin/plugin.json` in the plugin's directory.